**Q: Which contract terms does Anthropic's privacy-legal plugin ask a processor to take positions on, and what counts as a hard no?**

The processor-side table in the plugin's practice profile template covers customer DPAs (data processing agreements) and has six terms. Each has a placeholder example in the "Never" column:

- **Audit rights:** on-site audits without notice
- **Breach notification:** windows tighter than the team can meet
- **Subprocessor changes:** approval required per subprocessor
- **Data location:** a hard commitment to a single data center
- **Deletion on termination:** immediate deletion
- **Liability for data:** uncapped liability

These entries are bracketed placeholders in a template that the cold-start interview fills in with the team's own positions. Each term also has "Our standard" and "Fallback" columns. The plugin lives in the claude-for-legal GitHub repository.